Suppose an MCP server connects at turn ten, a plugin loads, or the user grants a permission mid-session. On Claude models with preserved thinking, such as Claude Fable 5.2, reasoning is checked against the earlier tool set, so the newcomer must arrive without disturbing it. Big catalogues that go mostly unused are handled alike: omit what is not yet enabled. On the turn a tool is ready, add it to the end of `tools` with `defer_loading: true`, then append a `role: "system"` message holding a `tool_addition` block (Claude API beta `mid-conversation-tool-changes-2026-07-01`).